A subtitle-editing assistant runs every stored string through a tidy-up step that collapses spaces and straightens quotation marks. The step also touches Claude's earlier replies, reasoning included. On the next turn, the Claude API returns a 400 `invalid_request_error`:

```text
messages.{i}.content.{j}: `thinking` or `redacted_thinking` blocks in the latest assistant message cannot be modified. These blocks must remain as they were in the original response.
```

Thinking blocks hold Claude's reasoning, and the tidy-up step edited one. Two other changes trigger the same error: putting thinking blocks in a different order, and dropping one from a run of blocks.

The fix is to keep assistant turns away from the cleanup code. The developer stores each assistant turn as the API returned it and resends it unchanged, with any `redacted_thinking` blocks still in place.